**Three quiet rounds, then a question about cutting**

When a part of a draft has gone through 3 iterations in a row without substantial changes, Claude is instructed to turn from editing to trimming and ask the user if anything could come out with no loss of important information. This rule is the quality check of Refinement & Structure, the second of three stages in the doc-coauthoring skill. Anthropic publishes that skill in its anthropics/skills repository on GitHub, at `skills/doc-coauthoring/SKILL.md`.